Which kinds of content are using the most of Claude's working memory right now, and how large has that memory grown? Claude Code can answer both questions in the middle of a session. It gives an overview of the context size, lists the categories that occupy the most room in the context window, and draws a graphic of how usage is divided. To get that view, run:

```
/context
```